**I run a tiny studio and write my invoices by hand in a document editor, which gets old fast. Someone told me the PDF.net plugin for Claude can make a brand-new PDF just from a description. Is that true, or does it only change files I already have?**

Your friend is right. The PDF.net plugin for Claude generates new PDFs from a prompt, in addition to editing existing ones. Its listing in the Claude marketplace gives invoices, contracts and proposals as examples of documents it can create this way. You describe the document you want in the chat. Among the plugin's tools, the one named for this job is `generate_pdf_document`.